**We retired a service, and its Claude API key is still live. Can a script switch it off and relabel it?**

*I'd like to do both from Python during our cleanup job, ideally without two different methods.*

One method covers both. The Admin API, which manages an Anthropic organization, deactivates and renames API keys through the key update call. Setting `status="inactive"` deactivates the key, and `name` gives it a new label:

```python
client.beta.organization.api_keys.update("apikey_...", status="inactive", name="New Key Name")
```

The first argument is the key's ID, which has the form `apikey_...`. In TypeScript the sub-resource is spelled `apiKeys`, and the operation keeps the same shape. You need an SDK release from August 26, 2026 or later.